After creating a Workspace through the Claude API, Mehdi Schwartz wants his provisioning script to record where its data is stored and where its requests may run. The beta Create Workspace endpoint (`POST /v1/organizations/workspaces`) reports this in the `data_residency` object of the returned `BetaWorkspace`:

```json
"data_residency": {
  "allowed_inference_geos": "unrestricted",
  "default_inference_geo": "global",
  "workspace_geo": "us"
}
```

`allowed_inference_geos` lists the permitted inference geos as an array of `"global"` and/or `"us"`, or it is the string `"unrestricted"`, which allows all geos, so Mehdi's code has to handle both an array and a string. `default_inference_geo` is `"global"` or `"us"` and applies when a request omits the parameter. `workspace_geo`, whose value is `"us"`, is the geographic region for workspace data storage, and it cannot be changed once the Workspace has been created.